A lasting hole in an organization's recorded activity and transcripts is the cost of switching off Anthropic's Compliance API. Suppose an organization disables it on Monday and enables it again on Friday. New Activity Feed activity from those days was never recorded, and in a Claude Enterprise organization, local session transcript content from those days was never captured. Neither can be retrieved afterward, because data left uncaptured while the Compliance API is off is unrecoverable.